**Q: Is there a special resume endpoint or token for picking up a Claude API turn that stopped with `pause_turn`?**

You continue with an ordinary request. A `pause_turn` stop reason means the API's server-side loop for tools like web search or code execution reached its iteration limit. Append the paused response to `messages` as a new assistant message, leave its content exactly as received, and call the API again. The server carries on from the point where it stopped. In the Python SDK:

```python
messages.append({"role": "assistant", "content": response.content})
response = client.messages.create(
    model="claude-opus-5-6", max_tokens=16000, messages=messages, tools=tools
)
```

Add no user message after it. If any response so far has had a `container`, also pass the last `container.id` as `container`.